"Can I ask the server for only the members who are almost out of room?" For Claude Enterprise spend limits the answer is no, since no request parameter filters on closeness to the cap. Your own code fetches the effective limits and does the division for every member with a positive cap. With a threshold of 80 percent, spend of `"45000"` against a cap of `"50000"` gives 0.9 and is flagged, while `"20000"` against the same cap gives 0.4 and is not. In Spend Limits API terms, the ratio is `period_to_date_spend` divided by `amount`.